`aws-external-anthropic:UpdateComplianceSettings`, granted on `Resource: "*"`, lets an IAM principal switch on the Compliance API for Claude Platform on AWS. The switch itself is the **Compliance API** toggle on the Compliance page in the Claude Console. The action is part of the `AnthropicFullAccess` policy, so a principal with that policy already holds it.